**Role permissions at a glance in self-hosted Claude Managed Agents**

The roles `admin`, `developer`, and `user` set what a single sign-on caller can do on the server. The server API key has the same reach as `admin`.

| Role | Agents, skills, sessions, vaults, memory stores | Environments |
| --- | --- | --- |
| `admin`, server API key | See and change everything | Create, change, delete, and create their keys |
| `developer`, `user` | See and change only what the caller created | List, read, and run sessions in them |